**Q: My guess is that people only go back and forth with Claude because they gave vague instructions. True?**

The numbers in Anthropic's AI Fluency Index (February 2026) don't fit that guess well. The report compared Claude.ai conversations with iteration, where users built on earlier exchanges to refine their work, to conversations without it. Iterative conversations contained more clear direction:

- Users clarified their goal in 54.5% of them, versus 30.9% without iteration.
- They provided examples in 44.4%, versus 21.8%.
- They specified a format in 32.4%, versus 16.1%.

The comparison covered 8,424 conversations with iteration and refinement and 1,406 without.